**Calling `aws` or `gcloud` by name from a helper script**

A script that produces inference tokens for Claude Desktop on 3P, known as a credential helper, can run `gcloud` or `aws` by name alone. This holds when the user starts the app from Finder or the Dock as well as from a terminal. The reason is that standard install locations and the login shell's search path are added to the app's launch environment to form the helper's `PATH`.